While reviewing a colleague's script that withdraws unanswered invitations to their Anthropic organization, a backend developer named Tomás stops at the headers. One line names an API version, and he wants to know whether the call needs it and what value belongs there.

The script calls the Claude API's Delete Invite endpoint, `DELETE /v1/organizations/invites/{invite_id}`, a beta organization endpoint that deletes a pending invite. This endpoint accepts a header called `anthropic-version`. Its value is a string, and the header is optional for this call. Anthropic's example request does send it, with the value `2026-10-21`:

```bash
curl https://api.anthropic.com/v1/organizations/invites/$INVITE_ID \
    -X DELETE \
    -H 'anthropic-version: 2026-10-21' \
    -H "Authorization: Bearer $ANTHROPIC_API_KEY"
```

Tomás leaves the line in, since it matches that example, and notes in his review that the header is not required.